Reachability from inside the container decides which server address a production worker gets. With a self-hosted Claude Managed Agents server, you might have `ant beta:agents list` working in your terminal against the quickstart stack at `http://127.0.0.1:8400`, and be tempted to reuse that address for the container that runs a session. The container can't contact the server there. Pick an address that works from within the container, and put it in the container's `ANTHROPIC_BASE_URL` variable.